With limited time, a startup founder building her first AI agent must decide whether to polish the agent or build ways to test it. Doppel's Head of Applied Cyber, quoted in Anthropic's case study on the phishing defense company, argues for both: "We’ve learned it’s important to invest in how much we measure performance as much as the agent itself." The executive names three practices: building evaluations early, making sure they reflect real customer value, and making sure there is a feedback loop from the real world. In that view, "This foundation provides the confidence to move faster as the models get better." Doppel's routine illustrates the idea. When a new model ships, an automated suite compares its accuracy and cost with the current model, usually within a day.